Changing `anthropic` too early in the Helm chart's egress policy can cut off the old pods of a live MCP tunnel stack in Claude Enterprise. Hold its value until a second egress policy change. In the meantime the forward proxy still has to be allowed, so give its address range and port, in the form below, as one more item in `networkPolicy.egress.mcpServers`:

```yaml
- {cidr: 10.20.0.15/32, port: 3128}
```